**Am I right that a picture's `r:embed` value has to match an entry in a separate rels file?**

You are. An embedded image needs a matching relationship in `ppt/slides/_rels/slideN.xml.rels`. The PowerPoint XML Reference in the Pitch Agent plugin's pitch-deck skill (anthropics/financial-services) shows this entry:

```xml
<Relationship Id="rIdLogo" 
  Type="http://schemas.openxmlformats.org/officeDocument/2006/relationships/image" 
  Target="../media/logo.png"/>
```

Its `Id` of `rIdLogo` is the same string that appears in the picture's `<a:blip r:embed="rIdLogo"/>`, and `Target` names the image file. The reference warns that a missing relationship or invalid XML can corrupt the entire file. It says to always work on a backup copy and to insert images with python-pptx.